**I hit a limit in Claude for Government yesterday. Do I have to file a request to get my allowance refilled?**

No request is needed. Your allowance comes from your seat tier, which is the allowance package an administrator assigned to you, and it is measured in two windows that run at once. The 5-hour window caps how much you can use in a short burst, and the 7-day window caps your use over a full week.

Each window refills automatically on its own schedule, so you don't have to take any action to get the allowance back. The two windows are independent in their timing, which means the 5-hour one refilling doesn't tell you that the 7-day one has.